Scheme, host, and any port: those are the only parts of a telemetry destination URL kept in records created from December 16, 2026 onward, giving values like `https://collector.example.com`. Earlier records still hold the complete URL, so a report spanning that date can contain both forms. The records are the `platform_telemetry_destination_created` and `platform_telemetry_destination_updated` activities in the Activity Feed of the Claude Compliance API.